Suppose an agent's Notion key should go only to `api.notion.com`, and only in request headers. In Claude Managed Agents, currently in beta, these are two distinct restrictions on a vault's `environment_variable` credential, whose secret replaces a sandbox placeholder in outbound requests. The destination is limited by listing the host in the `allowed_hosts` array under `networking`. The position within the request is limited by a different setting that works independently of the host list: `injection_location`.